To develop a personal view of how their job could change in a year of using AI well, a scientist can write notes alone for five minutes and only then put the question to Claude, keeping the notes hidden. The course that sets this task predicts five reasonable ideas, much like those anyone in the field would receive. The notes are then pasted into that chat with a request to build on and improve them. AI Fluency for Scientists (beta) on Claude Academy uses this sequence to illustrate its "You at the front" role, where the person frames the question.